**Three variables for the first Vercel deploy**

Three values have to be set with `vercel env add` before the webhook function first goes live: `ANTHROPIC_ENVIRONMENT_ID`, which takes the `env_...` ID of the self-hosted environment, `ANTHROPIC_ENVIRONMENT_KEY`, and `ANTHROPIC_WEBHOOK_SECRET`, which holds just a placeholder for now. `npm install` and `vercel link` come before them, run in `vercel/`. Afterwards `vercel deploy --prod` publishes the project and prints `https://<project>.vercel.app`. That sequence is the deploy procedure of the claude-quickstarts Vercel self-hosted sandbox demo.